An insurance broker's assistant tool keeps three quote sites open side by side in one browser. The engineer maintaining it sees some actions that say which site's tab they mean and others that say nothing, and he wonders where the silent ones should land.

In the Claude API's beta browser toolset, the `find`, `form_input` and `get_page_text` actions each accept an optional `tab_id` field, typed as a string or null. It names the tab to act on. When it is omitted, the action defaults to the active tab.

So this `find` input searches whichever tab is active:

```json
{ "query": "search bar" }
```

Adding a `tab_id` string directs the same search at a particular tab. The choice matters for `form_input` as well, because its target is an element reference, and references are scoped to the tab that produced them.